Is a stored file a PDF or a PNG, and what was it called? An admin tool that displays one Claude Files API file can answer both questions from the ID, without looping through the full file list. In Python, a single lookup returns an object with the name in `filename` and the MIME type in `mime_type`:

```python
file_info = client.files.retrieve_metadata("file_011CNha8iCJcU1wXNR6q4V8w")
label = f"{file_info.filename} [{file_info.mime_type}]"
print(label)
```

`client` here is an `anthropic.Anthropic()` instance. The Anthropic SDK calls this single-file lookup `client.files.retrieve_metadata`.